`submitted` is the status in which every task MUST begin under Model Context Protocol (MCP) proposal SEP-1686 (Tasks, created 2025-10-20). A task is a durable state machine tracking a request, and `submitted` means the request has been received and queued for execution. From there it may move to `working`, `input_required`, `completed`, `failed`, `cancelled` or `unknown`. The receiver, which handles the request, MAY go straight from `submitted` to `completed` if execution completes immediately. The proposal is kept as a historical record of the experimental tasks feature in the `2025-11-25` specification.